An engineer at a wind farm needs somewhere to store turbine readings, split by day, and also wants a saved query that colleagues can read as if it were a table. The BigQuery REST API handles both through `POST /projects/{p}/datasets/{d}/tables`, as the bigquery-api skill of the bigquery plugin (anthropics/claude-tag-plugins) documents. For an ordinary table, the body names the table, gives its columns, and can set partitioning and clustering:

```
{"tableReference":{...},"schema":{"fields":[...]},"timePartitioning":{"type":"DAY","field":"ts"},"clustering":{"fields":["a","b"]}}
```

Here `timePartitioning` partitions by day on the `ts` column, and `clustering` lists the columns `a` and `b`. For the saved query, which is a view, the engineer sends a `view` object instead of `schema`:

```
"view":{"query":"...","useLegacySql":false}
```

The same endpoint creates either kind, and the body decides which.